Users get no notice from Claude Code when an administrator turns on machine identification for OpenTelemetry export through managed settings. Informing them is left to the administrator, who should explain that each machine's `host.name` and `host.id` now go out with the telemetry. It matters because a machine's name often includes someone's name, while its ID identifies the machine over time. The setting in question is `OTEL_RESOURCE_INCLUDE_HOST=1`, and both attributes stay off by default until it is set.